The token-verification library in a ski-rental booking backend asks for two settings: who issues the identity tokens, and where the keys come from. The developer guesses `auth.claude.com` for both, because the login page lives there, and considers bundling a key file with each release.

For signing in with Claude, both values sit on a different host. The discovery document, the published configuration for sign-in, gives them as:

| Field | Value |
| --- | --- |
| `issuer` | `https://identity.anthropic.com/users` |
| `jwks_uri` | `https://identity.anthropic.com/users/jwks.json` |

The first value fills the issuer setting. The second replaces the bundled file: fetch the signing keys from `jwks_uri` instead of hardcoding them. `auth.claude.com` hosts other things, such as the authorization and token endpoints. Signing in with Claude is in beta, so endpoints can change.